The real-world name of a person or company can be recorded on a Claude API user profile, although no type of profile requires it. A platform reselling Claude access supplies the client company's name on the `passthrough` profile if it knows it. The text is limited to 255 characters and is passed as the top-level `name` parameter when calling `POST /v1/user_profiles`.